**Quick one: which fields tell me when someone signed up for a Claude Academy course and when they got the badge?**

Use `created_at` for the sign-up and `badge_issued_at` for the badge. Both appear on every Academy Enrollment that the List Academy Enrollments endpoint (`GET /v1/organizations/academy/enrollments`) returns to Claude Enterprise organizations, and both use the RFC 3339 timestamp format.

`created_at` records when the member first enrolled, for example `2026-12-03T16:20:00Z`. `badge_issued_at` records when the member's badge for the course was issued, for example `2026-12-08T18:04:10Z`. It is null while the member has no badge, so check for null before parsing it as a date.